Routing Claude API traffic from Java through a proxy may need no code at all, because the Anthropic Java SDK client uses JVM proxy settings such as `-Dhttps.proxyHost` by default. An application that wants to name the host and port itself wraps them in an `InetSocketAddress`, builds a `java.net.Proxy` from that address, and gives it to the client builder's `proxy()` method.

```java
Proxy proxy = new Proxy(Proxy.Type.HTTP, new InetSocketAddress("proxy.example.com", 8080));

AnthropicClient client = AnthropicOkHttpClient.builder()
    .fromEnv()
    .proxy(proxy)
    .build();
```